**My understanding is that Eedi's questions are just scored right or wrong, like any other math quiz. Is that accurate?**

Not according to how Eedi describes them. Eedi's listing in the Claude marketplace calls its math items Diagnostic Questions and says they "go beyond right and wrong to reveal student thinking and deepen insights." The stated aim is to show how a student is reasoning, not only whether the final answer was correct. The same listing ties this to revealing student strengths and misconceptions. These are claims made in the listing for the Eedi plugin, which can be added to Claude from the marketplace on claude.com.